In a 3D-printing shop's queue manager, Claude assigns jobs to machines through the Claude API. Two jobs once landed on the same printer because both assignments came in a single response. The developer wrote a guard: if a response contains several calls, switch on one-at-a-time behavior in the next request. The doubled assignments keep appearing, and the switch looks ignored.

The setting involved is `disable_parallel_tool_use`, and the likely trouble is timing. It isn't retroactive: adding it to a later request has no effect on tool calls that Claude made earlier. By the time the guard fires, the `tool_use` blocks, which carry Claude's calls, already exist.

Set `disable_parallel_tool_use` on the request that returns `tool_use`. For this shop, that is the request asking Claude to assign the jobs, not the follow-up that carries the results.